**A copied API call inside the runner**

Pasting a system prompt and tool list into an eval script and rebuilding the Claude API request there looks like a convenient shortcut. The trouble is that the rebuilt request silently measures something other than the shipped setup. For an eval to describe the product, the runner must go through the same door that production traffic uses, which means calling the app's real entry point.